**Q: I keep seeing 85% and 40% quoted for Nomura Research Institute. Those are the document review savings, aren't they?**

Those numbers refer to something else. In Anthropic's case study, the 85% and 40% figures come from Nomura Research Institute's (NRI) internal production innovation with AI. NRI achieved productivity improvements of up to 85% in testing processes and 40% in development processes. The result for the Claude-powered document review system is a separate figure: a 50% reduction in review times for complex Japanese business documents with specialized terminology. Anthropic's case study says the internal productivity results support NRI's continued AI expansion across Japanese businesses.